`->beta->messages` is the beta counterpart of `$client->messages` in the Anthropic PHP SDK, and streaming from the Claude API through it changes two pieces of code. First, the `MessageAccumulator` that builds the final message is created with `MessageAccumulator::forBetaMessages()` where the non-beta path uses `forMessages()`. Second, the events and their deltas (the partial pieces of content) are instances of the `Beta`-prefixed classes in the `Anthropic\Beta\Messages` namespace, so `instanceof` checks have to name those classes.

```php
// $stream was opened through ->beta->messages
$accumulator = MessageAccumulator::forBetaMessages();
```